**Q: Two tool events look identical in my Claude Managed Agents logs, yet the session halted after one and not the other. How can Ruby code tell which one is held up?**

A: Read `evaluated_permission` on the event. A value of `:ask` means the call is paused until your client makes a decision. This applies equally to `agent.tool_use` and `agent.mcp_tool_use` events, so match both in one branch:

```ruby
case event.type
in :"agent.tool_use" | :"agent.mcp_tool_use"
  puts "\n[Using tool: #{event.name}]"
  if event.evaluated_permission == :ask
    # paused: send a user.tool_confirmation event
  end
else
  # other events
end
```

Two situations produce the pause. One is the `always_ask` permission policy. The other is the `auto` policy when it made no determination about that call, which means an agent configured with `auto` still needs this check in its stream loop.